# Briefing for reviewers: reading a tabular-review grid in Google Sheets

This briefing is for lawyers who receive a Google spreadsheet built to the spec of the tabular-review skill, which belongs to the corporate-legal plugin in Anthropic's claude-for-legal repository.

**Finding a document.** The `Review` sheet is the main grid. A merged work-product header occupies row 1 and the column labels sit in row 2, so documents start at row 3, one per row. The document's name or link is in column A. Each column of the review schema follows from column B onward.

**Reading the colors.** A cell's fill shows its state. Default fill means `answered`. Light yellow marks `unclear` or `needs_review`, and light gray marks `not_present`. The fills are applied in a Sheets API `batchUpdate` call, using `repeatCell` with `userEnteredFormat.backgroundColor`.

**Seeing the quote behind a cell.** Hovering over a cell reveals its note, which holds the source quote. The spec chooses notes over comments because a note is a persistent annotation and a comment is a collaboration thread. Notes turn into comments on export to `.xlsx`. They do not print, so a workbook headed for paper or PDF should carry the quotes in its `Flags` sheet as well.

**Recording a check.** After each group of columns comes a `Verified` column, empty by default. Its dropdown, set with `setDataValidation`, offers `✓ | ✗ | ?`.

**Sorting and counting.** Some workbooks include a hidden `_state` column for each data column. Conditional formatting rules based on it produce the color coding more cleanly than per-cell formatting, and the colors survive sorting. The spec also recommends a named range over every column, so that pivot tables, conditional counts and other downstream formulas stay readable.